Data engineer Mei-Lin has a slow check that should look only at shell commands and may need up to two minutes. She also has a quick logger that should see every tool Claude uses in her Python pipeline.

`HookMatcher` in the Python Agent SDK covers both cases. It decides which tool calls run a hook, the SDK's term for an event callback, and how long the hook gets:

```python
options = ClaudeAgentOptions(
    hooks={
        "PreToolUse": [
            HookMatcher(matcher="Bash", hooks=[check_command], timeout=120),
            HookMatcher(hooks=[log_tool_use]),
        ],
    }
)
```

Here `check_command` and `log_tool_use` are her two async callbacks. With `matcher="Bash"`, the first runs on Bash tool calls, and `timeout=120` gives it 2 minutes. The second `HookMatcher` has no matcher, so it matches every tool. It also leaves out `timeout`, which means the per-event default timeout applies.